The retry script that a developer wrote for a ski resort's lift-status assistant begins by wiping everything the previous attempt left, on the theory that a clean slate avoids surprises.

For a Claude Enterprise MCP tunnel, that first step has to come out of the script. What must survive before setup runs again depends on the deployment tool:

- On Helm and on Argo CD, keep the `mcp-tunnel` Secret. An install with another install name uses that name instead.
- On Docker Compose, keep the `data/` directory.

These locations can hold a certificate authority (CA) that is already on the tunnel, and setup keeps such a CA. The resort deploys with Docker Compose, so the developer removes the line that deletes `data/` and then reruns setup. If the tunnel is a research preview one, the repair instructions apply only on release 3.0.0 or later.